**"Key people" in the Claude for Legal Company Profile**

"Key people" is the last heading of the Company Profile template in Anthropic's `claude-for-legal` repository, the profile that all Claude for Legal plugins share. It contains two fields:

```
**GC / Head of Legal:** [Name]
**Escalation chain:** [Name → Name → Name, or "set per plugin"]
```

The first names the GC or Head of Legal. The second lists named people in the order of escalation, or it can be marked "set per plugin" instead.